**I'm new to managing ad budgets. How can I tell partway through the month whether we'll overspend, using the Whatagraph Marketing plugin?**

Use budget-pacing, which the Whatagraph Marketing plugin for Claude includes for this. Pacing means checking whether spending is on track against the plan. budget-pacing does that across clients, channels and campaigns and gives you three things. The first is spend to date compared with plan. The second is projected spend at month-end, or at flight-end. The third is the daily spend needed to land on budget. The projection tells you whether you are heading over, and the daily figure tells you what rate would bring you back in line.